**The `/model/{model-id}/invoke` path on `bedrock-runtime`**

The `/model/{model-id}/invoke` path of Amazon Bedrock's `bedrock-runtime` endpoint identifies the Claude model in the URL itself, as in `/model/global.anthropic.claude-opus-5-6/invoke`. The JSON body of a raw cURL request to that path holds the remaining parameters: `anthropic_version` set to `bedrock-2023-05-31`, `max_tokens` for the output limit, and the `messages` array.

```json
{
  "anthropic_version": "bedrock-2023-05-31",
  "max_tokens": 1024,
  "messages": [{"role": "user", "content": "Hello, world"}]
}
```